Company branding is a Claude Cowork customization available to owners on Team and Enterprise plans. It applies to the Cowork home screen, and owners add it in **Organization settings**. The option is one of the owner controls for organizations whose members still see Chat and Cowork as separate options.